# How to handle older clients when moving an MCP server to revision 2026-07-28

Model Context Protocol (MCP) versions `2025-03-26` through `2025-11-25` already used Streamable HTTP, but with four mechanisms that revision 2026-07-28 does not contain:

- sessions assigned through the `Mcp-Session-Id` header and ended with HTTP DELETE;
- a standalone Server-Sent Events (SSE) stream, opened with HTTP GET, for server-initiated messages;
- JSON-RPC requests sent by the server on SSE streams;
- stream resumption through `Last-Event-ID`.

**Step 1: Decide which clients to serve.** The options are 2026-07-28 alone, the earlier Streamable HTTP versions too, or also the deprecated HTTP+SSE transport from 2024-11-05.

**Step 2: If serving 2026-07-28 only, handle leftover traffic predictably.** The server SHOULD behave as follows.

| Incoming traffic | Response |
| - | - |
| GET or DELETE on the MCP endpoint | `405 Method Not Allowed` |
| `Mcp-Session-Id` header | Ignore it; never mint or echo a session ID |
| `Last-Event-ID` header | Ignore it, since streams cannot be resumed |

**Step 3: If interoperating with `2025-03-26` through `2025-11-25`, implement those revisions.** The server implements the behavior that the matching older revision describes. This is in addition to the version-negotiation fallback, in which a client that finds no modern server falls back to the `initialize` handshake.

**Step 4: If serving HTTP+SSE clients, keep both of their endpoints.** The old transport's SSE endpoint and its POST endpoint should stay up next to the MCP endpoint, the single POST path that Streamable HTTP defines (for example `https://example.com/mcp`). Merging the old POST endpoint into the new MCP endpoint can be done, but it may add complexity that is not needed.